Rewording a custom Skill's description and publishing it as a new version can cost you a cached prefix on the Claude API. The risk applies to Messages requests that use prompt caching and reference the Agent Skill with `"version": "latest"`, since they move to the new version and its changed description. Requests tied to one version ID stay on the version they name, which is why version pinning for custom Skills also helps prompt caching.